**Hermoso SEO & AI Search only reports on a site and doesn't write anything itself, correct?**

No, it writes as well. The Claude marketplace listing for the Hermoso SEO & AI Search plugin says that it can write llms.txt and structured data, research keywords, and write briefs and blog posts. It can also publish the briefs and blog posts it has written, with one condition that the listing spells out: publishing happens after you approve them. The reporting side, such as page audits, sits alongside this content work in the same plugin.